The Pre-Delivery Final Check in the initiating-coverage skill's quality checklist (Anthropic's anthropics/financial-services repository) has eight items. Both the DOCX and XLS files exist. The DOCX is 30-50 pages, embeds 25-35 actual PNG/JPG charts, includes 12-20 comprehensive tables and runs 10,000-15,000 words. Three to five tested hyperlinks all work, 10 spot-checked numbers match between DOCX and XLS, and page 1 carries the "INITIATING COVERAGE" header. The checklist closes the list with: "If ANY item fails, DO NOT DELIVER. Go back and fix."